**Worked example: a coordinator with a researcher and itself**

Suppose a lead agent should spawn a research agent and also invoke itself. With the `anthropic_beta_agent` resource of the Anthropic Terraform provider, both go in `multiagent.coordinator.agents`, the list of agents that the coordinator may spawn as session threads.

```terraform
resource "anthropic_beta_agent" "researcher" {
  model = { id = "claude-opus-5-5" }
  name  = "Researcher"
}

resource "anthropic_beta_agent" "lead" {
  model = { id = "claude-opus-5-5" }
  name  = "Lead"
  multiagent = {
    coordinator = {
      agents = [
        { agent = {
          id      = anthropic_beta_agent.researcher.id
          version = anthropic_beta_agent.researcher.version
        } },
        { self = {} }
      ]
    }
  }
}
```

Two entries fall within the allowed 1–20. An entry can be an agent ID string, a versioned `{"type":"agent","id","version"}` reference, or `{"type":"self"}` for recursive self-invocation. After `self` and string forms are resolved, the entries must name distinct agents, with no more than one `self`; this list meets both conditions.

The researcher sets no `multiagent`, which matters because the depth limit is 1. Referenced agents must also exist and must not be archived.

Setting `version` to the researcher's `version` attribute makes the entry follow new versions. The attribute is optional, and a specified value must be 1 or higher.

The `self` block is empty because it has no attributes. Should someone swap that entry for another agent outside Terraform, the plan would not show it.

Besides `agent` and `self`, an entry has a third optional block, `advisor`. It takes an optional `model` string holding a Claude model id, and that model must be permitted as an advisor for the agent's own model, here `claude-opus-5-5`.